**A second user message vanished from history in my async tool loop. I'm using this Python helper from Anthropic's example. Why?**

```python
def add_results(results: list[ToolResultBlockParam]) -> None:
    if last_results:
        messages.pop()
    for result in results:
        last_results[result["tool_use_id"]] = result
    messages.append({"role": "user", "content": list(last_results.values())})
```

That helper expects only tool results in the last message. When no response from Claude follows the previous results, it pops the last message and rebuilds it from `last_results`, so any user text there is dropped. The example sends just one user message to the Claude Messages API, at the start.

To accept more, store the user's text apart from the results. Have the helper build each `user` message itself, with the text placed after the tool results.